**A label read that never completed (Inference hooks, Claude Enterprise)**

Anthropic allows 1 second for reading Microsoft Purview labels from an upload covered by a beta file check. If time runs out, the file frame sent to the organization's AI security server gives the reason `time_limit`. Other causes have their own reasons: an upload route that reads no labels gives `not_supported`, and a read that failed, that Anthropic skipped, or whose answer Anthropic couldn't rely on gives `failed`. Anything else gives `null`. All four belong to one Inference hooks result, the `sensitivity_labels.type` value `not_checked`.

```json
"sensitivity_labels": { "type": "not_checked", "reason": "time_limit" }
```